The file `sample-report-output.md` in Anthropic's GitHub repository `anthropics/claude-code-monitoring-guide` is an example of a "Claude Code Productivity Report". A note at its top says that it is "a sample report generated by Claude Code using the Linear MCP integration and telemetry metrics." Because the document is a sample, its figures (such as a total cost of $103.45) and its tickets (such as KAS-10 through KAS-15) are sample data. They show what a finished report looks like and should not be read as real results.